The customize skill of Anthropic's legal-clinic plugin names five safeguards that it calls load-bearing and says should not be removed. They are the "NOT final work product" framing on `/draft`, plain-language standards on client-facing outputs, "does NOT decide case acceptance" on `/client-intake`, "NOT substantive advice" on `/client-letter`, and the scaffold-not-analysis framing on `/memo`. Its stated reason is that students ship work product, so if the safeguards go, the risk of student work reaching a client without supervisor review goes up.